Almost all Claude traffic from a property-management portal belongs to one workspace, but the monthly tenant newsletter should go to another. The portal is written in PHP, and its API key isn't scoped to a single workspace.

For such a key, the Claude API PHP SDK has two ways to name the workspace. One is the `workspaceID:` argument on each `create()` call. The other is a middleware, a function that can change each outgoing request, setting the `anthropic-workspace-id` header for the whole client. They can be combined, and a `workspaceID:` on a call wins over the middleware. The portal registers this for its usual workspace and passes `workspaceID:` only on the newsletter call:

```php
use Anthropic\Client;
use Psr\Http\Message\RequestInterface;
use Psr\Http\Message\ResponseInterface;

$workspaceMiddleware = function (RequestInterface $request, callable $next): ResponseInterface {
    if (!$request->hasHeader('anthropic-workspace-id')) {
        $request = $request->withHeader('anthropic-workspace-id', 'wrkspc_...');
    }

    return $next($request);
};

$client = new Client(requestOptions: ['middleware' => [$workspaceMiddleware]]);
```